**Changing and managing user profiles from TypeScript**

Modifying an existing user profile is a POST request, not PUT or PATCH, sent to /v1/user_profiles/{user_profile_id}. GET on that URL reads the profile and DELETE removes it. New profiles and listings go through /v1/user_profiles, with POST and GET respectively. The Anthropic TypeScript SDK groups these operations as `update`, `retrieve`, `delete`, `create` and `list` on `client.userProfiles`.

```ts
client.userProfiles.update(userProfileID, { ...params })   // -> UserProfile
client.userProfiles.retrieve(userProfileID, { ...params }) // -> UserProfile
client.userProfiles.delete(userProfileID, { ...params })   // -> DeletedUserProfile
client.userProfiles.create({ ...params })                  // -> UserProfile
client.userProfiles.list({ ...params })                    // -> UserProfilesPageCursor
```